**The Report desktop usage to this organization switch**

**Report desktop usage to this organization** is an organization switch that affects Claude Desktop on third-party (3P) apps configured from the Enterprise Admin Console. While it is on, the app sends usage analytics counts to `api.anthropic.com` every few minutes during use. These counts continue even when all the keys that turn off connections to Anthropic, such as `disableEssentialTelemetry` and `disableNonessentialTelemetry`, are set.